`allowManagedPermissionRulesOnly` and `allowManagedHooksOnly` are boolean keys in Claude Code managed settings, the organization-wide policy tier that user and project settings cannot override. With the first set to `true`, only permission rules from managed settings apply, and users and projects can't add their own. With the second set to `true`, only managed and admin-approved hooks run.

```json
{
  "allowManagedPermissionRulesOnly": true,
  "allowManagedHooksOnly": true
}
```